**Q: I spotted some `anthropic-managed-agents-*` headers on requests from our self-hosted Claude Managed Agents server. What are they?**

They carry IDs that your own server generated. When the Claude API is the inference provider (the service answering model calls), each model call includes up to three of them:

* `anthropic-managed-agents-session-id` holds the ID of the session that the call is serving.
* `anthropic-managed-agents-agent-id` holds the ID of the agent for that session.
* `anthropic-managed-agents-environment-id` holds the ID of the environment for that session.

These headers are specific to the Claude API. With any other inference provider, Microsoft Foundry included, the server never sends them.